# Design note: version floor for a tool-using agent on the Anthropic TypeScript SDK

**Context.** The agent runs on the tool runner of the Anthropic TypeScript SDK, mixes client-executed tools with the web fetch tool, and uses compaction. This note records which release supplied each piece.

**Compaction.** Support arrived in two stages. Version 0.126.0 (2026-09-15) added the compaction parameter and signed compaction blocks at the API level, in beta. Version 0.127.0 (2026-09-18) then gave the tool runner its `compactBeforeNextTurn()` method. Calling that method requires 0.127.0 or later.

**Tool execution.** Version 0.129.0 (2026-09-28) made it possible to start tool calls while the reply is still streaming, as an optional behavior. The same release introduced `ClientToolUnion`, a type covering client-executed tools.

**Web fetch.** Error handling should include `content_too_large`, a web fetch error code added in 0.125.0 (2026-09-10). The `url_sources` addition to the tool came in 0.126.0.

**Thinking.** The `between_tools` thinking type dates from 0.129.0. Entries named `thinking_mismatch_allowed` were added to `input_transformations` in 0.126.0, in beta.

**Cache diagnostics.** This feature reached general availability in 0.129.0. It appears as `diagnostics` on the request type `MessageCreateParams` and on the response type `Message`.

**Not used here.** Version 0.126.0 also added enum types for the workspace data-residency geo fields.

**Decision.** The floor is 0.129.0, set by the streaming option for tool calls, `ClientToolUnion`, `between_tools` and `diagnostics`. The compaction parameter, signed compaction blocks and `thinking_mismatch_allowed` entries were released as beta features and are tracked as such.